**Q: I use the `claude-api` skill that ships with Claude Code. Lately it sets `eager_input_streaming` on my tools and kicks off agent jobs with `user.define_outcome`. Where did that come from?**

Both came from an update to the skill. Claude Code 2.1.271, dated September 14, 2026, changed the bundled `claude-api` skill in two ways.

First, the skill was updated to enable `eager_input_streaming` on streaming custom tools. Second, it was updated to start deliverable-shaped Managed Agents work, meaning work aimed at producing a deliverable, with `user.define_outcome`. Each change had its own scope: the first concerned custom tools that stream, and the second concerned Managed Agents work of that deliverable kind. Seeing them in those situations is the intended result of the update.